Knowing when a market figure is from and where it came from is something one Claude marketplace plugin says it provides for all of its numbers. That plugin is Equibles, built for stock research on live market data. Its listing states that each figure it returns carries both a date and a source, and it also describes the plugin's filings coverage as coming with line citations.